**Q: A colleague told me Claude Code only retries 429s for API key users. I sign in with my claude.ai subscription, so am I out of luck?**

Your colleague's information is out of date. Claude Code retries temporary 429 throttles, and for claude.ai subscription sign-ins this includes 429 throttles that don't carry your plan's quota headers. Before v2.1.199, Claude Code retried those particular throttles only for API key and Enterprise sign-ins, which is probably what your colleague remembers.

One kind of `429` is excluded. Claude Code doesn't retry a gateway's spend-limit `429`, because that response isn't a throttle. For that case, look up the "Spend limit reached" error.